**Works on the Compute Engine VM, but my workstation has nothing set up**

*A colleague's script calls Claude Models on Google Cloud (Anthropic managed) from a VM without any login step. Why does that work, and what do I need locally?*

The SDK client takes its token from Application Default Credentials (ADC), and the right ADC source depends on where the code runs. On Google Cloud services such as Compute Engine, GKE, or Cloud Run, the client automatically uses the service account attached to the workload. That explains the VM.

For local development, sign in with gcloud:

```bash
gcloud auth application-default login
```

If calls misbehave afterward, check whether ADC is working:

```bash
gcloud auth application-default print-access-token
```